**Quick one from a slightly lost team lead: I want to know whether a teammate is an admin of one of our Workspaces. How would I find that out with the Claude API?**

Call the Get Workspace Member endpoint with the Workspace's ID and your teammate's User ID, then read `workspace_role` in the response.

```bash
curl https://api.anthropic.com/v1/organizations/workspaces/$WORKSPACE_ID/members/$USER_ID \
    -H 'anthropic-version: 2026-10-21' \
    -H "Authorization: Bearer $ANTHROPIC_API_KEY"
```

The Claude API answers with a `WorkspaceMember` object, the record of that user's membership in that Workspace. Its `workspace_role` field tells you the role the person holds there, and in Anthropic's example response the value is `"workspace_admin"`.